**Thread coverage of `ant beta:sessions connect`**

How much of a multiagent session `ant beta:sessions connect` shows depends on the view. A multiagent Claude Managed Agents session is one in which the agent that the session runs delegates to other agents. The terminal view follows just the primary thread, and that thread contains the messages passed between the session's agent and its delegates. Adding `--web` opens the browser viewer, which follows every thread. Both views require `ant` CLI 1.32.0 or later.